**Losing reasoning although the messages are untouched**

A harness can leave every message intact and still lose earlier reasoning on Sonnet 5.5, Claude Mythos 5.1 or Claude Fable 5.2. Two causes sit outside the message history. A plugin connects mid-conversation and adds to the tool list, or the application re-renders its system prompt between requests so that it differs from what was sent before. Both matter because a `thinking` block's `signature` covers the set of `tools` and the top-level `system` prompt along with prior messages. The Claude API's preserved-thinking check, which compares that record to the request, treats either change as a break.